A portfolio manager at a small fund already has an account with a financial research service, and she does much of her drafting and thinking in Claude. She wants the two connected, so that she can ask about a public company's numbers in Claude and get figures from the account she already uses.

If her account is with Kepler, the Kepler plugin in the Claude marketplace is made for this. Its listing describes it in one line: "Connect your Kepler account for sourced financial analysis and model building." Sourced analysis here means that answers come with citations to SEC filings, earnings transcripts and market data. Model building covers requests such as a 3-statement model, delivered as an Excel workbook. She finds the plugin at https://claude.com/marketplace/plugins/kepler and uses the "Add to Claude" link on that page.